**Can any of Anthropic's pre-built Agent Skills look at an existing PowerPoint deck, or do they only generate new files?**

The `pptx` (PowerPoint) Skill goes beyond generation: it creates presentations, edits slides and analyzes presentation content. It is one of four pre-built Agent Skills, which are ready-made packages of instructions and resources for document work. The other three cover these jobs:

- `xlsx` (Excel) creates spreadsheets, analyzes data and generates reports with charts.
- `docx` (Word) creates documents, edits content and formats text.
- `pdf` (PDF) generates formatted PDF documents and reports.

All four are offered on claude.ai, the Claude API and some cloud platforms, but not in Claude Code. On the Messages API, list each Skill's `type` and `skill_id` in `container.skills` and include the code execution tool, whose container the Skills run in.